**My understanding was that the whole Sonnet line can reason between tool calls on any Microsoft Foundry deployment. Is Claude Sonnet 4.6 fine on the Azure-hosted one?**

Claude Sonnet 4.6 is the exception. Interleaved thinking, where Claude reasons about one tool result before making its next move, is Available for Claude Sonnet 4.6 through the Messages API on Microsoft Foundry (hosted on Anthropic) and on Claude Models on Google Cloud (Google managed). Microsoft Foundry (hosted on Azure) doesn't list that model for the feature.

Three other Sonnet versions match your expectation. Claude Sonnet 5.6, Claude Sonnet 5.5 and Claude Sonnet 5 are Available on both Foundry hosting options and on the Google-managed platform, so any of them is a listed choice for an Azure-hosted agent.